The competitor-pricing report that an outdoor gear retailer's agent produces is slower than the merchandising team would like, and a few sections are thin. The developer's instinct is to swap the model, rewrite the system prompt and trim the tool list in one go, then rerun and compare.

The report comes from a dynamic workflow run in Claude Managed Agents, where the agent runs many agents in phases in the background. The agent wrote that workflow, and the first step toward making a run cheaper, faster or better is to read it before changing anything. Otherwise the developer is adjusting settings around a plan she has never seen.

Once she knows what to change, she updates the agent with `POST /v1/agents/{id}`, or through its file under `ant apply`. The update creates a new immutable version, which lets her compare versions side by side or roll back.